**Q: Could someone walk me through a concrete case? Say a user asks my Claude-powered app what the weather is like right now. What happens behind the scenes?**

With tool use, which lets Claude request outside data through your application, it goes like this. Your prompt contains the user's question and details about how to retrieve weather data. Claude recognizes that it needs current information and requests weather data for the specific location the user named. Your server calls a weather API, gets the real-time conditions, and sends them back to Claude. Claude then combines that fresh data with the user's question and gives an accurate, current answer.